Members on claude.ai may assume that nothing about a file goes to their organization's AI security server until they send their message. For covered uploads that assumption is wrong: the server receives the file's details at the earlier step of attaching it. An organization should explain this to its members when it uses file checks, the Inference hooks beta for Claude Enterprise that lets the server allow or deny uploads.